Canto's AI-driven product development lifecycle is the process the company built after its older one began to get in the way. CEO Wain Kellum told Anthropic that as 3X engineering productivity spread, many steps in the existing process had become bureaucracy. He said Canto found that speed does not have to be traded for quality, on the condition that workflows are redesigned and AI tools do much more of the work. That also means rethinking job responsibilities and how Product and Engineering partner.